Looking for a past Claude Code conversation from a different project or worktree takes one extra step, because each conversation is a session bound to the directory it ran in. The session list starts out limited to the current worktree and expands to other worktrees or projects through keyboard shortcuts. The command that opens this list is `/resume`.